**Where are the Managed Agents agent calls in the Anthropic Python SDK? I was looking for a delete method too.**

Agents live in the beta namespace, at `client.beta.agents`. Four methods return a `BetaManagedAgentsAgent`:

- `create(**params)` sends POST /v1/agents.
- `retrieve(agent_id, **params)` sends GET /v1/agents/{agent_id}.
- `update(agent_id, **params)` sends POST /v1/agents/{agent_id}.
- `archive(agent_id)` sends POST /v1/agents/{agent_id}/archive.

The fifth, `list(**params)`, sends GET /v1/agents and returns `SyncPageCursor[BetaManagedAgentsAgent]`, a cursor-paginated page. Those five methods include `archive` but no `delete`.

```python
agents = client.beta.agents.list()
agent = client.beta.agents.archive(agent_id)
```

The name `client` refers to your SDK client, and `agent_id` is the agent's ID.